Claude Opus 5.6, according to Anthropic, can work for hours on complex jobs while needing little steering, meaning little direction from a person along the way. Anthropic's changelog gave two examples of such jobs: auditing a large codebase and tracing an outage to its root cause. The claim was made about Opus 5.6 specifically, in the entry that also announced Claude Sonnet 5.6.